**Retrieving plugin marketplaces beyond the first page**

A Claude Enterprise organization may have more plugin marketplaces than one response holds, since the Plugins API returns 20 items per page by default. To continue, the caller repeats `GET /v1/organizations/plugin_marketplaces` with the `page` query parameter set to the token from the previous reply:

```
GET /v1/organizations/plugin_marketplaces?page=page_MjAyNi0wOS0xNlQxNDowNTowOVo
```

List Plugin Marketplaces supplies that token in the top-level response field `next_page`.